# How to get your marketplace's skills exempted when Claude Code `/status` lists them as ignored

This procedure is for administrators who enabled `allowManagedPermissionRulesOnly` in Claude Code. With that setting on, developers may be prompted for tools that a plugin's skills and commands pre-approve in their `allowed-tools` frontmatter, and `/status` may list a skill from your marketplace as ignored.

1. **Declare the marketplace in managed settings.** A managed `extraKnownMarketplaces` entry exempts `allowed-tools` in that marketplace's plugins:

   ```json
   {
     "extraKnownMarketplaces": {
       "your-marketplace": {
         "source": { "source": "github", "repo": "your-org/your-marketplace" }
       }
     }
   }
   ```

2. **If you rely on the allowlist, look at the entry type.** In Claude Code v2.1.284 or later, a match in `strictKnownMarketplaces` also earns the exemption, unless the matching entry is a `hostPattern` or `pathPattern`.

3. **Confirm who supplies the entry.** Entries handed down by an embedding host as parent settings earn no exemption.

4. **Compare paths for a `github` allowlist entry.** The entry's `path` field should equal the path that the marketplace was added with, or both should leave the path out.

5. **Inspect an inline marketplace.** When you define the marketplace inline with the `settings` source, leave out `command` plugin entries. Every `npm` plugin entry needs a `registry` field and a bare `package` name, for example `@example/formatter`. The name can't contain a version, a URL, or an `npm:` alias.

Steps 4 and 5 are examples of a general rule: the marketplace's entry has to meet the conditions for its own type.